An engineering-onboarding assistant should answer questions about the company's GitHub projects. Its developer began hand-writing wrappers for GitHub calls, then wondered where a token would go in the agent's definition.

Claude Managed Agents lets an agent declare an MCP server, a service at a URL whose tools the agent can use. In the Ruby SDK this takes two matching pieces in `client.beta.agents.create`: an `mcp_servers` entry that gives the server a name, and an `mcp_toolset` entry in `tools` that refers to that name.

```ruby
agent = client.beta.agents.create(
  name: "GitHub Assistant",
  model: :"claude-opus-5-6",
  mcp_servers: [
    {type: "url", name: "github", url: "https://api.githubcopilot.com/mcp/"}
  ],
  tools: [{type: "mcp_toolset", mcp_server_name: "github"}]
)
```

The token has no place in this declaration. Authentication belongs in a vault, a store of credentials that is attached when a session is created.